**The intake.md template**

`intake.md` is the file that the `/demand-intake` skill in Anthropic's claude-for-legal repository writes for a demand letter. Its template opens with a work-product header and a status of `intake`, `ready-to-draft`, `drafted`, `sent` or `closed`. Sections follow for Posture (which the draft skill reads), Parties, Triggering event, Legal / contractual basis, Desired outcome, Deadlines, Prior outreach, Distribution and Strategic (if applicable), then a Seed documents table. The last section, Materiality assessment, records the auto-heuristic's verdict and the user's own call: material, immaterial, or TBD at post-send.